**We ran a multiome experiment, so we have RNA and ATAC from the same cells. I figured PeakVI is what the bio-research plugin recommends for analyzing both together. Correct?**

Not quite. PeakVI is a model for scATAC-seq accessibility data. For multiome data, or separate RNA and ATAC measurements from the same cells, the PeakVI reference in the scvi-tools skill of Anthropic's bio-research plugin sends you to MultiVI for joint RNA+ATAC analysis, or alternatively to the WNN approach, short for weighted nearest neighbors. It also notes that labels can be transferred from RNA to ATAC using a shared latent space. That reference offers these as pointers only and includes no runnable code for the integration.